Connecting a ledger (MYOB, NetSuite, QuickBooks, Xero, or Zoho Books) is the starting condition for four commands in Anthropic's Small Business plugin. Tax preparation starts on it, although the tax math applies only to a US business, in `/tax-prep`. Payroll planning starts on it and relies on Gusto or QuickBooks Payroll for the timesheet leg, in `/plan-payroll`. Paying bills needs a mail connector as well, either Gmail or Microsoft 365, in `/pay-the-bills`. Closing the month needs the ledger alone, in `/close-month`.